**A new scan project owner looks like a removed member**

When ownership of a Claude Code Security scan project passes to one of its members, the Compliance API feed (`GET /v1/compliance/activities`) shows a `claude_security_scan_project_ownership_transferred` entry for the transfer. The same person is also logged as removed from the members, although they still have access in their new capacity as owner. A reader that treats every removal as a revocation would misread this case. The removal appears as a `claude_code_security_scan_project_member_updated` activity whose `action` is `"member_removed"`.